**The first settings policy on a Claude apps gateway**

A Claude apps gateway policy, defined under `managed.policies` in `gateway.yaml`, can deliver Claude Code settings to developers. The first policy that does so has a side effect: by default it turns off most MDM and `managed-settings.json` settings. Before adding it, an administrator should check how Claude Code combines managed sources. The warning holds even for a small change, such as a policy added only to deliver `CLAUDE_STREAM_IDLE_TIMEOUT_MS` as a fix for long-thinking timeouts.